"Next step / approvals needed" closes a preserved-thinking migration report, the write-up of how a Claude API integration breaks or keeps `thinking` blocks on models such as Opus 5.5 and later. It holds one of three things: a measurement budget, an eval prerequisite, or "no changes recommended". The third counts as a successful outcome and should be stated plainly. It applies when the measured slice replayed thinking on most turns and nothing was dropped.